**Q: Planning our move to Claude Opus 5.6 next sprint. Where are the request options it might reject written down?**

Open the Claude Opus 5.6 migration guide and go to "Request requirements":

```text
https://platform.claude.com/docs/en/models/opus-5-6/migration-guide#request-requirements
```

That part of the guide covers the settings that can return a 400 error on `claude-opus-5-6`. Forced tool use (requiring the model to call a tool), prefill (supplying the beginning of the model's answer), and sampling parameters (controls over token selection) are among them. The guide as a whole is about moving code from an earlier model to Claude Opus 5.6. To have Claude check your own project without changing anything, Anthropic also suggests this prompt:

```text
/claude-api list what breaks moving to claude-opus-5-6. Don’t edit code.
```